**Letting group membership decide roles**

Arjun administers a research lab's Claude organization, which sits under a parent organization. He sets each person's role by hand from a spreadsheet, although the company's sign-in apps already have groups for this.

Group mappings replace the spreadsheet. In the child organization's admin settings, under **User provisioning**, he chooses SCIM directory sync or just-in-time (JIT) provisioning and turns on **Enable group mappings**. He then selects + on a role, assigns a group and chooses its identity provider, the single sign-on application the group belongs to. This setup is done in each child organization.

Seat-tier mappings work the same way, but they are available for Claude Enterprise organizations only. Arjun's parent organization connects multiple identity providers, a beta feature for parent organizations enrolled in centralized management, on Enterprise plans and Claude Platform.